Claude Cowork, part of Anthropic's Claude product family, can be used on three kinds of platform: web, desktop, and mobile. It is not restricted to desktop use, and it is not restricted to the web or to mobile either. A person asking where Claude Cowork runs can be told that all three of those platforms are options.